A freelance developer is building her first phone agent for a client and is unsure how the platform's maker expects these agents to be set up. She would like answers drawn from official documentation while she works.

The Vapi MCP connector for Claude addresses this. According to its Claude marketplace listing, Claude can search Vapi's documentation through Vapi's docs provider and load Vapi's best-practice skills, so that Claude builds agents the way Vapi recommends. The connector's tool list includes:

- `ask_vapi_docs`
- `get_api_schema`
- `get_connection_info`

She can put her question to Claude in plain words and have it search the Vapi documentation, then continue building the voice agent in her Vapi account with Vapi's best-practice skills loaded.